Checkout at a second-hand bookshop includes a step where Claude Haiku 5.5 grades a seller's note as "like new", "good" or "worn". It's a one-word job, it's still too slow at `low` effort, and the developer wants no reasoning anywhere in the turn.

On the Messages API, `"disabled"` is the `thinking.type` value for models that accept it, as Claude Haiku 5.5 does. Claude then doesn't think at any point in the turn, and the response has only text and tool calls. In the Python SDK:

```python
client = anthropic.Anthropic()

response = client.messages.create(
    model="claude-haiku-5-5",
    max_tokens=1024,
    thinking={"type": "disabled"},
    messages=[{"role": "user", "content": "Grade as like new, good, or worn. Label only: spine creased, pages clean."}],
)
```

There is an effort ceiling: Claude Haiku 5.5 and Claude Opus 5 take `disabled` only at `high` effort or lower. The `thinking` object carries no field besides `type`.